**Do open conversations need restarting for a Mythos upgrade?**

Earlier reasoning carries over, so preserving it is no reason to restart. A verified organization can take a conversation begun on `claude-mythos-5`, continue it on `claude-mythos-5-2`, and keep what the first model reasoned. The mechanism is thinking block compatibility: Claude Mythos 5.2 is able to read Claude Mythos 5's blocks. The opposite move behaves differently, as the API discards Claude Mythos 5.2's blocks for Claude Mythos 5 while letting the request succeed.